**One key check, three ways to start it**

Testing a customer-managed encryption key (CMEK) from a different interface doesn't give you a different test. A single check sits behind all three entry points, and what makes it fail varies with the key's provider: AWS KMS, Google Cloud KMS or Azure Key Vault. The three entry points are **Add** on claude.ai, **Verify** in the Claude Console and the validate call in the Admin API. The Claude Console labels a failure **Connection failed**.